The office manager of a small architecture studio writes up a short note for colleagues whenever the team adds something to Claude. A designer has asked for a plugin that reads PDFs from links, and the manager wants to record what comes in the package and whether any part of it talks to an outside address.

The plugin is PDF Token Saver, and its Claude marketplace page answers both questions under "What's included." It has two components. The first, Pagespool for MarkItDown, connects to api.pagespool.com. The second is named pdf-token-saver, and its description covers summarizing a PDF link, reading a paper or report, and answering a question about a PDF. The manager's note can therefore list two parts and one named host, api.pagespool.com, which belongs to the Pagespool for MarkItDown entry.